**Q: What should I type to try out the Account Intelligence Agent in agent-sdk-workshop?**

Begin with the default test prompt: "Brief me on Pelledryn Data Sciences (A-2201) before Friday's renewal call". A-2201 is the mock account that looks healthy but hides a risk. The breakout suggests three more prompts:

- "Review all four accounts with upcoming renewals. Which needs attention first?"
- "Is Azurite Clinical Networks (A-3340) salvageable or should we expect churn?"
- "What's the upsell play for Glasswick Content Works (A-1908)?"

These match the account archetypes. Azurite has declining usage and three support tickets in the last month, and Glasswick is a rock-solid, multi-year customer where the open question is what to expand.